Turning several generated segments into one 4K video, in the QuickDesign skill of the claude-plugins-community repository, starts with clips produced by `quickdesign video generate`. An `ffmpeg` concat joins them; the skill notes that this step only muxes the clips and loses no quality:

```bash
ffmpeg -f concat -safe 0 -i concat.txt -c copy final.mp4
```

The resulting `final.mp4` is then passed to the Topaz upscaler through `quickdesign video upscale`, which writes the 4K result to `./final-4k.mp4`:

```bash
quickdesign video upscale ./final.mp4 \
  --provider topaz --resolution 4k -o ./final-4k.mp4 --wait
```